Forty rules into a do-and-don't list for her cooking school's assistant, Mireille noticed that students kept asking things she hadn't covered. She was calling Claude through Amazon Bedrock and wanted answers that sounded like one of her instructors without writing a rule for every case.

A role-based system prompt suits this. A system prompt is guidance that Claude receives separately from user messages, and it can name a type of professional in place of listing rules. Claude then responds as that person naturally would. The responses are consistent, adopt the role's mindset and constraints, and stay focused and on-brand, and Mireille doesn't need to anticipate every scenario. In Python:

```python
system_prompt = """
You are a cooking school instructor. Your job is to answer student questions
about techniques and ingredients.
"""

response = client.converse(
    modelId=model_id,
    messages=messages,
    system=[{"text": system_prompt}]
)
```